**Q: What comes back when a plugin version upload works? I'm coding for a 201 and expecting the whole plugin.**

Adjust both expectations. A successful Create Plugin Version call (`POST /v1/organizations/plugins/{plugin_id}/versions`, Claude Enterprise Plugins API) returns HTTP 200, and the body is the stored version, marked `"type": "plugin_version"`. Its fields are `id`, `components`, `content_scan`, `created_at`, `created_by`, `description`, `display_name`, `manifest_version`, `plugin_id`, `reach`, `release_notes`, and `type`. The new version becomes the one served to members unless the Plugin's served version has been pinned, so read the Plugin back if you need to see which version it serves.